**Q: I've done plenty of C++ threading. How does the Zoom plugin's `VirtualMic` example start and stop its audio thread?**

`VirtualMic`, the Windows Video SDK virtual microphone class in the Zoom plugin of Anthropic's knowledge-work-plugins repository, ties the thread to two SDK callbacks. `onMicStartSend` opens the PCM file in binary mode if a file was set, printing an error when the open fails. It then sets the `std::atomic<bool>` flag `m_sending` and launches a `std::thread` that runs the send loop:

```cpp
m_sending = true;
m_sendThread = std::thread(&VirtualMic::SendLoop, this);
```

`onMicStopSend` reverses this by clearing the flag, joining the thread and closing the file if it is open:

```cpp
m_sending = false;
if (m_sendThread.joinable()) {
    m_sendThread.join();
}

if (m_fileStream.is_open()) {
    m_fileStream.close();
}
```

The destructor likewise clears the flag and joins the thread.